`availableModels` is a Claude Code managed setting that limits gateway model discovery, the opt-in startup query to a gateway's `/v1/models` endpoint. Discovery adds to the `/model` picker only the models that this setting allows. A model that the gateway returns and `availableModels` doesn't allow isn't added, even when its `id` contains `claude` or `anthropic` and so passes the discovery filter.